**Q: My MCP App asks Claude to open our pricing page, and users get a popup first. Did I break something?**

Nothing is broken. When an MCP App (the app your connector embeds in Claude) sends a `ui/open-link` request for a web URL, Claude's default is to show an **Open external link** confirmation modal before navigating. The modal displays the destination URL, and its purpose is to keep an embedded app from silently redirecting the user somewhere. If the user confirms, the link opens in a new tab. A connector published in the Connectors Directory can skip the modal for destinations it has allowlisted, provided the request follows a real user gesture. Custom connectors and locally configured servers can't declare such an allowlist.